Sensitivity label blocking in the Claude Office add-ins (Enterprise plans) can be tested with two items: a Word, Excel, or PowerPoint file whose blocked Microsoft Purview label does not apply encryption, and an email with a blocked label sent from another account. Allow a few minutes after labeling them, and 15 minutes after changing the list of blocked labels. Open the file and select the email, and the task pane shows that Claude is unavailable. Attach the file in another document, and the upload does not happen.